`write:claude_code_managed_settings` lets an Enterprise Admin API key change whether Claude Code managed settings apply organization-wide or by group, and change the group order. It also creates, replaces, and deletes each group's settings, and sets, replaces, and clears the default settings. `read:claude_code_managed_settings` reads that same configuration: the mode, the order, the per-group settings, and the defaults for everyone else. The Claude Code Managed Settings API is in beta, and neither scope reaches beyond the organization where the key was created.